**Q: We're planning to hand over our quality manual at the start of Claude for Manufacturing setup. Am I going to get asked for all the same information again afterward?**

You shouldn't have to type it again. Step 2 of the plugin's `onboarding` skill is the document drop, and the skill tells Claude to put any question that one of those documents already answered as "confirm or correct", naming the file it came from. The skill's own example reads: *"Your quality manual says AS9100 Rev D, certificate expiring March 2027 — still right?"* You either agree or fix the value. The instruction to Claude is never to ask the user to retype what they just handed over.